**Moving a memory to an archive folder**

*We're tidying a Claude Managed Agents memory store and want old entries under `/archive/`. My plan was to create a copy at the new location and delete the original. Is there a simpler way in Python?*

One `update` call does it. Memory stores (public beta) rename or move a memory when you give `memories.update` a new `path`, identifying the memory by its ID:

```python
client.beta.memory_stores.memories.update(
    mem.id,
    memory_store_id=store.id,
    path="/archive/2026_q1_formatting.md",
)
```

The destination has to be free. If another memory already lives at that path, the API answers `409` with `memory_path_conflict_error`, the same error that `memories.create` returns for an occupied path. Pick an unused name for each archived entry.